**Q: An `endpoint_changes` entry shows identical `previous_host` and `host`, and another has an empty `host`. Bug?**

Neither is a bug. In the Compliance API activity `claude_desktop_deployment_configuration_updated`, which logs changes to an organization's Claude Desktop deployment configuration, both fields hold only a lower-case host name or IP literal, with the port when it is not 443. A path or query string is never shown. The two values are therefore equal when another part of the URL, such as a tenant path, changed. An empty `host` means the update removed the setting or the new value has no recognisable host name. An empty `previous_host` means the setting was not set before the update or its stored value had no recognisable host name.